# Why a Claude Code upgrade can change a gateway deployment

An LLM gateway is a service that an organization runs between Claude Code on developer machines and a model provider, forwarding each request upstream. The gateway does not decide everything about how Claude Code behaves. Part of that behavior ships inside the installed version of Claude Code, so a new release can make a deployment act differently even though nobody has touched the gateway configuration.

Three areas can shift on upgrade without raising any error:

1. **Feature-flag defaults**
2. **Model capability assumptions**
3. **The default model and model aliases**

Each of the three has a setting that holds it steady from one release to the next.

Feature flags show how the shift happens. Some sessions don't fetch feature flags from Anthropic, such as sessions on a cloud provider and sessions with telemetry turned off. Those sessions rely on the flag defaults that come with the installed version. If a release changes one of those defaults, the affected developers get the new behavior as soon as they upgrade.

Model selection follows the same pattern. Every Claude Code version carries its own choice of the model that a new session starts on, along with its own answer for what short aliases such as `opus` and `sonnet` resolve to. A developer who selects `opus` before and after an upgrade may reach a different model.

An administrator controls the timing of these changes by pinning developers to a version that has been tested. The pin is `requiredMaximumVersion`. An organization that distributes Claude Code through its own channel uses `DISABLE_UPDATES` for the same purpose.